`completions.create` belongs to the Text Completions API, one of two generation-related features that `anthropic` Python SDK 1.x removed. The names `HUMAN_PROMPT`, `AI_PROMPT` and `max_tokens_to_sample` identify the same API in 0.x code. The second removal covers the sampling parameters `temperature`, `top_p` and `top_k`. For those three, a match counts only if it feeds an Anthropic SDK call.

```bash
rg -n -F "completions.create" src/
rg -n -F "max_tokens_to_sample" src/
rg -n -F "top_k" src/
```